**Computer use: Claude operating a desktop**

Computer use is a Claude feature for direct interaction with a desktop environment. With it, Claude controls a computer the way a person would, so the result of a request is a completed task and not only a description of the steps or a block of generated code.

Five abilities make this possible. Claude takes screenshots to see what the screen currently shows. It clicks buttons and links. It types text into forms and applications. It moves between different applications and browser tabs. It also follows multi-step processes that depend on visual feedback, where the screen has to be seen as the work proceeds.

Those abilities fit three kinds of work: quality assurance (QA) testing, automating repetitive workflows, and exploring complex applications. QA testing is where the feature is particularly valuable, because that job consists of interacting with a user interface and verifying that everything works as expected.

The desktop that Claude controls should not be your own. A typical setup has a Docker container that runs a desktop environment, a browser instance that Claude can control, and a chat interface where you give Claude its instructions. The whole arrangement is completely isolated from your main system. Always run computer use in an isolated environment of this kind. The reason is security: isolation lets Claude work with applications and websites while your personal data and your system's security stay out of the way of risk.